A practice manager is comparing two ways of preparing documents. Some staff fill in the firm's Smarter Drafter forms by hand, and others want to work through Claude. She asks whether the two routes could produce different text from the same answers.

According to Smarter Drafter's listing in the Claude marketplace, they do not. The Smarter Drafter MCP, which connects Claude to the firm's document automation engine, splits the work in two. Claude gathers the information and selects the template. The document itself is always generated deterministically by Smarter Drafter, meaning that fixed template logic assembles it, and the result is identical to completing the form manually. For the practice manager, the choice of route changes how the answers are collected, while the step that produces the document stays with Smarter Drafter.